The cold-start-interview skill in the privacy-legal plugin of Anthropic's claude-for-legal repository lists failure modes for Claude to avoid during setup, and one of them is assuming that GDPR applies. The skill notes that lots of US-only B2B companies are told they "should probably care about GDPR". Instead of taking that for granted, Claude is to ask whether the company actually has EU data subjects.